Marta maintains a tool that compares scanned building plans for an architecture firm, and she wants to send a whole set of drawings to Claude in one call. She remembers a ceiling of 32 MB per request and asks a colleague whether that number still holds.

On the native Claude API, it no longer does. Anthropic raised the request size limit for the Messages API from 32 MB to 128 MB, four times the earlier figure. The same increase covers the Token Counting API, so requests to either one can now be up to 128 MB. Marta calls the native Claude API directly, which is the condition for the higher limit; other platforms keep their original limits. A bundle of drawings that comes to 90 MB, too large under the old 32 MB cap, now fits in a single request.